**Anatomy of a Claude Code plugin**

A Claude Code plugin is assembled from components: skills, agents, hooks, MCP servers and several other types. Three things describe every component. It has a default folder inside the plugin. It has an optional key in the manifest, `.claude-plugin/plugin.json`, which replaces that folder or adds to it. And it has a name that the user sees once the plugin loads.

The manifest is the file `plugin.json`, kept in the plugin's `.claude-plugin/` directory. It stores metadata about the plugin, along with the `userConfig` values that Claude Code asks the user to supply. The file itself is optional, because Claude Code loads a plugin that has none. An author who does write one must include `name`, the only required field.

A small manifest with two optional fields looks like this:

```json
{
  "name": "my-plugin",
  "version": "1.0.0",
  "description": "Review, formatting, and database tools for this team"
}
```

Each optional field has a visible effect. The `description` string is what users read about the plugin in `/plugin`. The `version` value holds users on that version, here `1.0.0`, until the author changes it.

Where the users work also matters. If they are on claude.ai or in Cowork, the set of components that loads there differs from the set that loads in Claude Code. An author targeting those surfaces should check component support for them and not assume that everything in the plugin will load.